**LLM judge or string match for my Claude app's eval? Looking for a rule of thumb.**

Look at the shape of the output first. If the output space is constrained, such as a number, a label from a closed set or structured data, a programmatic check measures the answer itself and is deterministic and free. If the output is open-ended, like free-form prose with many valid phrasings, that check turns brittle and a judge (a model that reads and assesses the output) fits better.

Among the methods that fit, take the cheapest one that genuinely measures what you care about as the app's owner. A Claude app that extracts an invoice total can use exact match. One that drafts a reply to a customer needs judgment.